The `rfq-to-quote` skill in Anthropic's Claude for Manufacturing plugin tells Claude to compute no hour or price for a line until the estimator says yes at Gate 3 (the design confirmation at step 8) or gives an override that the record keeps. A yes at Gate 2, the bid/no-bid decision, does not count, and neither does "same as last time." The turn that shows the operation list does not price it too. The yes goes into the intake form's `gates_passed` with its lines and revision, and it does not carry over to a later drawing revision.